One build script at a drone-survey firm installs dependencies for both a Python report writer and a Rust image-indexing daemon. To save typing, the developer defines a single variable for the Google option's name and reuses it in both install commands.

A shared variable can't hold both spellings. Python and Rust each enable Claude Models on Google Cloud (Anthropic managed), the Anthropic-operated Claude API reached through a Google Cloud project, as an option of the main `anthropic` package. Python writes it with an underscore, Rust with a hyphen.

```bash
pip install -U "anthropic[google_cloud]"
cargo add anthropic --features google-cloud
```

Python then builds its client:

```python
from anthropic import AnthropicGoogleCloud
client = AnthropicGoogleCloud()
```

In Rust source code the module path goes back to an underscore:

```rust
let client = anthropic::platforms::google_cloud::Client::from_env()?;
```

Both clients are in beta, and the latest release of each SDK is the one to install.